**A script needs a library, and nothing can be fetched**

Picture an Agent Skill whose bundled Python script depends on a third-party PDF library. If that library is missing where the script runs, there may be no way to add it mid-task, because one platform offers neither a network connection nor runtime package installation. The safe practice is to name every needed package in `SKILL.md` and to verify its availability against the code execution tool documentation. The platform with these restrictions is the Claude API.